A support agent on Claude Managed Agents (beta) that answers one question at a time, with no fan-out to other agents, works alone, as does any simple or single-step agent. Two neighboring cases differ. Where answering involves handing the reading for a question to copies of the agent, the right setup is a roster (`subagents.predefined_agents`, the agents it delegates to) with `workflows: {"type": "disabled"}`. Where the request is for a team of specialists or helpers, dynamic workflows, which run many agents in phases, are turned on.